**Checking the role that a service account holds in a workspace**

To learn what role each service account has in a workspace, list that workspace's service account members with the Claude API. Every item in the result pairs the service account with its role, for instance `workspace_admin`. The role is reported in the `workspace_role` field, and the call that returns it is List Service Account Workspace Members (`GET /v1/organizations/workspaces/{workspace_id}/service_accounts`, authorized by an OAuth token with the `org:admin` scope, not an Admin API key).